Keeping Claude from stopping when the transcript shows no test commands is the purpose of one example that comes with the hookify plugin. Hookify lets users define hooks as markdown files that list patterns to watch for and messages to show, and it is published in Anthropic's claude-plugins-official repository on GitHub. The example that blocks stopping in this situation is the rule named `require-tests-run`, found in the file `plugins/hookify/examples/require-tests-stop.local.md`.